A Windows administrator notices that a web request carrying his account email was refused in Claude Code, even though the PowerShell flag was shortened and typed with a long dash pasted from a document.

Claude Code's privacy mod refuses a call that holds the address together with a word that declares who is calling, and a User-Agent is one such word. Two lists cover it. `USER_AGENT_WORD` matches `User-Agent`, `user_agent`, `--user-agent`, `-UserAgent`, a prefix of those flags, and `UA=`. `CLIENT_FLAGS` matches `curl -A`, `wget -U`, and `-User` for PowerShell's web commands and for Windows PowerShell's `curl` and `wget` aliases of them. PowerShell's other dashes count too: the en dash, the em dash and the horizontal bar. A shortened flag or an unusual dash therefore still marks the call as declaring an identity.